**Q: Before mapping my new dataset onto a scANVI reference, I figure its genes have to match the reference's genes. True? And what about genes my dataset lacks?**

True. The label transfer reference of the scvi-tools skill (bio-research plugin, Anthropic's knowledge-work-plugins repository) flags this in a code comment: "CRITICAL: Use same genes as reference". The query, meaning the new unannotated data, is subset to `adata_ref.var_names`. Reference genes missing from the query are added with zero expression and reordered to match the reference. The file builds a zero matrix for them and leaves the concatenation and reordering as a comment. Counts are then stored in a layer.

```python
adata_query = adata_query[:, adata_ref.var_names].copy()

missing_genes = set(adata_ref.var_names) - set(adata_query.var_names)

adata_query.layers["counts"] = adata_query.X.copy()
```